**Where archived Claude projects are found**

Archived projects in Claude appear at the bottom of the main projects list. They can also be opened from the archived projects tab on the Projects page at claude.ai/projects. Archiving, which is meant for organizing and decluttering the list, does not lock away a project's chats: conversations from an archived project can still be accessed.